Dana has just become head of a small sales team and has connected her call recordings to Claude, but she is unsure what to ask first.

The Fireflies connector listing offers sample requests she can borrow. For a missed meeting: "Catch me up on the standup I missed this morning." For a short excerpt: "Clip the part where the customer describes their onboarding problem." For patterns across a quarter: "What are the top objections across our sales calls this quarter? Give me a report." For getting ready: "Prepare me for tomorrow's call with Acme from our past meetings and Slack threads." For product input: "Go through this month's customer calls and list every feature request and who asked." The samples range from one meeting to a whole quarter of calls, and Dana can swap in her own client names and dates.